Passing `--dangerously-skip-permissions` to Claude Code in a dev container turns off permission prompts, and with them goes the chance to look over a tool call before it executes. The session can then contact anything the container's network policy allows. For that reason the flag should be combined with network egress restrictions, which are limits on the container's outbound traffic. The reference dev container in the `anthropics/claude-code` repository shows one approach with its `init-firewall.sh` script, though your own network controls can serve instead.